Noor, an analyst at a cookware brand, is documenting how her team tests whether AI answers mention the brand. She needs the exact names of the tools involved for her internal notes.

Her team uses Discovery research in Rampify, a plugin in the Claude marketplace. In Discovery research, six playbooks shape the questions a buyer would ask, Claude answers them, and Rampify records whether the business comes up and which sites get cited. Rampify's listing names six tools with the `discovery_` prefix:

```
discovery_submit_prompts
discovery_submit_subagent_results
discovery_submit_clarify_answers
discovery_submit_profile_enrichment
discovery_record_filed_spec
discovery_record_keywords_derived
```

Four of them begin with `discovery_submit_` and end in prompts, subagent results, clarify answers and profile enrichment. The remaining two begin with `discovery_record_` and end in filed spec and keywords derived. Noor can copy these six identifiers into her notes as Rampify's Discovery tools.